Claude Docs creates living documents, which are rich-text pages that a user and Claude write together. Claude drafts in front of the user, asks clarifying questions and explains its choices in comments. The user and their colleagues can edit the same doc at the same time, and changes save as they go. Claude Docs is part of paid plans, and on Team and Enterprise plans the admin must have it turned on. Editing a doc directly and commenting on it happen on desktop or web.